The Usage Metrics part of the sample Claude Code Productivity Report in Anthropic's `claude-code-monitoring-guide` repository charts how use is spread across five Claude Code tools: Edit, MultiEdit, Write, Read and Bash. Below the chart it lists session count (42), average session duration (28.5 minutes) and tool acceptance rate, given overall (78%) and separately for Edit (81%), MultiEdit (92%) and Write (65%). All of these values are sample data.

```mermaid
pie
    title Claude Code Tool Usage Distribution
    "Edit" : 356
    "MultiEdit" : 128
    "Write" : 73
    "Read" : 892
    "Bash" : 204
```